Housekeeping rosters at a hotel chain come from an agent whose fast model sometimes asks a stronger one for a plan. The developer guesses whether each plan is readable by checking the string for spaces, which is fragile.

The advisor tool (Messages API, beta header `advisor-tool-2026-03-01`) labels its results, so no guessing is needed. In this tool the fast model is the executor and the stronger one is the advisor. After a successful call, `content.type` in the `advisor_tool_result` block is `advisor_result` for plaintext or `advisor_redacted_result` for encrypted advice. In Python, on a block parsed from the JSON response:

```python
content = block["content"]
if content["type"] == "advisor_result":
    print(content["text"])
elif content["type"] == "advisor_redacted_result":
    print("Advice is encrypted")
```

Which variant appears depends on the advisor model: `claude-opus-4-8` gives plaintext and `claude-opus-5-6` gives encrypted advice. If the roster agent changes advisors during a conversation, it should keep both branches.